**Why a cheaper input price does not always mean a cheaper cache read on Claude models**

Prompt caching on Claude Platform has separate prices for writing tokens to the cache and reading them back. Claude Haiku 4.5 shows the full set. Per million tokens (MTok), input costs $1, output $5, a 5-minute cache write $1.25, a 1-hour cache write $2, and a cache read $0.10. The Batch API halves its input and output prices. For a 100,000-token manual, plain input comes to $0.10, a 5-minute write to $0.125, a 1-hour write to $0.20, and each read to $0.01.

That read price is 10% of base input, which is the general rule, but the share differs by model. It falls to 5% on Claude Opus 5.6, Claude Opus 5.5, Claude Sonnet 5.6 and Claude Sonnet 5.5, and to 2.5% on Claude Fable 5.2, Claude Mythos 5.2, Claude Fable 5.1 and Claude Mythos 5.1.

| Model | Input / output per MTok | Read share | Read per MTok |
| :-- | :-- | :-- | :-- |
| Claude Fable 5.2 | $8 / $40 | 2.5% | $0.20 |
| Claude Opus 5.6 | $4 / $20 | 5% | $0.20 |
| Claude Sonnet 5.6 | $2 / $10 | 5% | $0.10 |
| Claude Haiku 4.5 | $1 / $5 | 10% | $0.10 |

Sonnet 5.6 charges twice the input price of Haiku 4.5, yet their cache reads cost the same. Fable 5.2 and Opus 5.6 tie as well.

Price is only part of the comparison. Fable 5.2, Opus 5.6 and Sonnet 5.6 all provide a 1M-token context window, 128K max output and always-on adaptive thinking. Fable 5.2 defaults to `high` effort with a Jun 2026 knowledge cutoff, while the other two default to `medium` with an Oct 2026 cutoff.